# Questions and Answers: Where Claude Works Beyond the Chat Window

**Is Claude only available as a chat?**
No. Chat is where most people begin, but the same Claude appears in other places shaped for different kinds of work.

**What does the Claude desktop app add?**
It puts the same chat on your computer and adds quick entry from anywhere. On Mac, quick entry can also send screenshots and take dictation.

**I'm a developer. Which product fits my work?**
Claude Code, which is Claude in the terminal and the editor, made for engineers and developers.

**My team works in Slack. Can Claude join us there?**
Yes, through Claude Tag, which brings Claude into the team's Slack workspace. Tag Claude in a channel or a thread and it performs the task in that place. It draws on the conversation and on the tools your admin has connected.

**Can I stay in my spreadsheet, document or inbox?**
Claude runs inside Excel, Word, PowerPoint and Outlook. It also runs in Chrome and on mobile.

**Where do I mock up an interface?**
In Claude Design. It arranges screens, flows, prototypes and visuals as artboards in your design system, and you can edit those artboards by hand.

**How do I open Claude Design?**
There are three starting points: a conversation, your list of artifacts (the work products Claude makes beside the chat), and the Design entry in the sidebar if you have it.

**Which should a mixed team choose?**
Different members can use different ones. An engineer might work in Claude Code, a designer in Claude Design and an analyst in Excel, while the whole group tags Claude in Slack.